Two colleagues are trying parallel Claude Code workers. Marco uses whatever terminal came with his laptop and wants no extra setup. Aiko, on Windows, wants to watch every worker's output at the same moment.

Agent teams in Claude Code, an experimental feature enabled with `CLAUDE_CODE_EXPERIMENTAL_AGENT_TEAMS=1`, offer a display mode for each of them. A team consists of a lead session and teammates, which are separate Claude Code instances.

In-process mode suits Marco. All teammates run inside his main terminal, and it works in any terminal.

Split-pane mode suits Aiko. Each teammate gets its own pane, so she sees everyone's output at once and can switch to a pane to interact with that teammate directly. Split panes require tmux or iTerm2. Because she is on Windows, she runs both Claude Code and tmux inside WSL.